**Editing headers on a request that Sandbox Runtime's proxy forwards**

Stripping a header in every spelling a client might use is handled by Anthropic Sandbox Runtime's proxy through loose name matching: case is ignored, and `-`, `_` and `.` are interchangeable. The decider process lists names to drop in `removeHeaders` and values to add in `setHeaders`. Nine framing headers are off limits in both lists: `host`, `content-length`, `transfer-encoding`, `connection`, `upgrade`, `te`, `trailer`, `keep-alive` and `proxy-connection`. Credential headers can be supplied solely by way of `cred` and `credential`. All of these edits travel in the `allow` verdict of the `srt-proxy` decider protocol.